Marisol, a retired schoolteacher, got an email from her son saying he had paid for a few months of Claude so she could get help organizing her family recipes. She had never used Claude, had no account, and wasn't sure what to do with the message.

Her son sent her a Claude gift subscription, and the email itself is where redemption starts. She opens the gift email (a gift link works the same way) and clicks "Redeem your gift." Claude then asks her to sign in. Because she has no Claude account, she creates a new one at this step. Finally she confirms the redemption. She needs to do all of this on the web, since gift subscriptions can't be redeemed in the Claude mobile app, and within 365 days of the purchase date.